Volunteers at an animal shelter dread building slides for adoption-day talks, so a developer adds a "make my deck" box to the shelter's internal portal. She assumes it will take many rounds of corrections to get anything presentable from Claude Opus 5.6.

Claude's latest models, including Claude Opus 5.6, create presentations, animations and visual documents with strong instruction following, and the first attempt is usually usable. For best results, the prompt asks for the design qualities by name:

```text
Create a professional presentation on [topic]. Include thoughtful design elements,
visual hierarchy, and engaging animations where appropriate.
```

The portal swaps `[topic]` for whatever the volunteer typed, such as adopting senior dogs. Because a usable first result is usual and not guaranteed, the developer shows the deck for review before the volunteer presents it.